**The agent definition and the missing `thinking` field**

An agent definition in Managed Agents on Claude Platform has no `thinking` field. Thinking, the reasoning that Claude does before it answers, is always on in Managed Agents, and the product sets the thinking configuration itself. That leaves nothing for the field to control. The `thinking` setting, with values such as `{"type": "adaptive"}` or `{"type": "disabled"}`, belongs to the Messages API, where usage differs: a request there can turn thinking off on models that accept that value.